**How to give hooks and helper programs your gateway address in Claude Code**

This procedure is for admins whose Enterprise Admin Console connection points Claude Code at a gateway, on computers that also have managed settings.

1. **Know what the connection changes.** For a signed-in developer, the console's connection substitutes its own values for the provider base URL, custom request headers, cloud provider, region, project, and resource in the managed `env`. The console's **Model list**, if you have one, supersedes `availableModels`.

2. **Find programs that read the address.** Hooks, MCP servers, and credential helpers are not handed your gateway's address. They also aren't handed any base URL other than your cloud provider's own service address. What they see is the address that the managed settings or the developer set, or none. Claude Code versions before 2.1.336 do pass them the gateway's address, so a hook that relied on it loses the value after an update.

3. **Set the address in the managed `env`.** For a gateway, use `ANTHROPIC_BASE_URL`:

```json
{
  "env": {
    "ANTHROPIC_BASE_URL": "https://gateway.example.com"
  }
}
```

4. **Check for programs that launch `claude` themselves.** When one of these programs starts `claude` with `--bare` or with another configuration directory, that second `claude` uses the address from the managed settings, the project's settings, or the developer. If none of them sets one, its requests go to the Anthropic API or to the cloud provider's default address.

5. **Decide whether such launches should run at all.** With `enforceAnthropicSignIn` set, Claude Code refuses a `claude` that a program starts this way.